**A new folder that commands respect but monitoring misses**

On Linux, creating a folder after `initialize()` has a split effect. Commands wrapped with the sandbox from then on take the folder into account, yet violation monitoring never hears about it. The gap exists because the lists used for monitoring are taken once, at `initialize()`. This behaviour belongs to the Linux violation monitor in Anthropic Sandbox Runtime (srt).